A front-end developer is building a review screen for owners. For each connector that staff have asked for, it should show the name, when it was last requested, and who resolved it.

List Connector Requests (`GET /v1/organizations/connector_requests`) supplies those fields. It is part of the beta Connectors API for Claude Enterprise organizations only and requires the header `anthropic-beta: ce-connectors-2026-09-16`. Each item in `data` is a Connector Request, gathering members' asks for one connector in claude.ai's directory, with `type` `connector_request`:

```json
{
  "blocked": true,
  "connector_id": "connector_id",
  "created_at": "2019-12-27T18:11:19.117Z",
  "directory_connector": {
    "id": "id",
    "description": "description",
    "directory_url": "directory_url",
    "name": "name",
    "type": "directory_connector",
    "url": "url"
  },
  "latest_requested_at": "2019-12-27T18:11:19.117Z",
  "resolution_id": "resolution_id",
  "resolved_at": "2019-12-27T18:11:19.117Z",
  "resolved_by": {
    "email_address": "email_address",
    "name": "name",
    "type": "user_actor",
    "user_id": "user_id"
  },
  "status": "approved",
  "type": "connector_request"
}
```

Her screen can draw on `directory_connector.name`, `latest_requested_at`, `status`, `resolved_at` and `resolved_by.name`, with `blocked` as an extra column.